**Q: Agent goes quiet when the API has a hiccup. Any signal that it's retrying? I'd like to show "attempt 2 of N" in my UI. Claude Agent SDK, TypeScript.**

Watch for `api_retry` system messages. Version 0.2.77 of the Claude Agent SDK for TypeScript added them, and they are emitted when transient API errors are being retried. They expose four pieces of information: the attempt count, the maximum number of retries, the delay, and the error status. The attempt count and max retries give you an "attempt 2 of N" display, and the delay and error status can explain the wait. These messages require version 0.2.77 or later.